More than 50 documents is the volume threshold for handing a diligence category to Luminance, Kira or a similar bulk-review tool, since smaller sets are quicker to read directly. Volume alone is not enough. The clause being sought must be one the tool handles well (change of control, assignment, exclusivity, most-favored-nation or MFN, termination, auto-renewal), and the set must be reasonably uniform rather than contracts, letters and board minutes mixed together. All three requirements are set by `ai-tool-handoff`, a skill in the corporate-legal plugin of Anthropic's `claude-for-legal` GitHub repository.